A wine shop's pairing assistant holds its whole cellar catalogue in one long Python string, which it hands to Claude as standing instructions. The developer wants cheaper repeat requests but has put off the work, assuming the string must first be rebuilt as a list of dictionaries.

No rebuild is required. Automatic prompt caching in the Claude API Python SDK accepts `system`, the system prompt, as a plain string. The only addition is the top-level `cache_control` argument, which caches the last cacheable block in the request:

```python
import anthropic

client = anthropic.Anthropic()
response = client.messages.create(
    model="claude-opus-5-6",
    max_tokens=16000,
    cache_control={"type": "ephemeral"},
    system="You are an expert on this large document...",
    messages=[{"role": "user", "content": "Summarize the key points"}]
)
```

The catalogue text goes where the placeholder string stands. It should stay byte-for-byte the same between calls, since caching is a prefix match and any change invalidates what follows.